**Declined inquiries and stale checks in claude-for-manufacturing**

`bid_decision_state: declined` exempts an inquiry from every stale check under the intake form contract of Anthropic's claude-for-manufacturing plugin. The contract puts the principle as "a decision is never made stale." An estimator has already ruled on a declined inquiry, so surfacing it as waiting on the customer would put decided work back in the unbid book.